An administrator's Python dashboard lumps many Claude API failures under broad headings. He wants finer labels, so that a reached spending cap, a duplicate skill name and a disabled key appear as different rows, and he has started typing his own list of strings.

The `anthropic.types` module of the Anthropic Python SDK already exports specific error types, each paired with a type whose name ends in `ErrorDetails`. Examples include `EnforcedSpendLimitReachedError`, `ContractSpendLimitReachedError`, `RampLimitExceededError`, `InferenceGeoRequiredError`, `OrganizationOnHoldError`, `ClaudeCodeVersionTooOldError`, `CMEKKeyDisabledError`, `SkillNameTakenError`, `SandboxEgressRestrictedError`, `RequestBodyTooLargeAfterDecodingError` and `StorageNotReadyError`.

```python
from anthropic.types import (
    EnforcedSpendLimitReachedError,
    EnforcedSpendLimitReachedErrorDetails,
    SkillNameTakenError,
    SkillNameTakenErrorDetails,
    CMEKKeyDisabledError,
    CMEKKeyDisabledErrorDetails,
)
```

To find a companion type, he appends `Details` to the error's name, as with `StorageNotReadyError` and `StorageNotReadyErrorDetails`. His dashboard rows can take their labels from these exported names, which include two separate spend-limit types for the enforced and contract cases.